Architects at a small firm use a C# desktop add-in that checks room layouts. The developer wants Claude to call a measurement server running on each workstation over the Model Context Protocol (MCP), and needs to know which NuGet packages to add.

Two packages are involved. The Anthropic C# SDK's client-side MCP helpers, which convert MCP types into Claude API types, live in the separate `Anthropic.Mcp` package. The MCP client comes from the official `ModelContextProtocol` package:

```bash
dotnet add package Anthropic.Mcp
dotnet add package ModelContextProtocol
```

For tools, call `BetaMcp.ListToolsAsync(mcpClient)`. It takes the client alone, and its result goes to `client.Beta.Messages.ToolRunner()`, which executes tool calls automatically. Saved review prompts pass through `BetaMcp.Messages(messages)`. A building standard stored as an MCP resource goes through `BetaMcp.ResourceToContent(resource)` to become a content block, or through `BetaMcp.ResourceToFile(resource)` to become a file object for upload.